**Our cleanup job deletes projects and files through the Compliance API and gets 429s, though we're under the shared limit. Is there a cap on deletes?**

In the new projects experience, there is. Two calls count against a delete budget for your parent organization, in addition to the shared limit:

- `DELETE /v1/compliance/apps/projects/{project_id}` on a project in the new projects experience
- `DELETE /v1/compliance/apps/chats/files/{claude_file_id}` on one of that project's files

When the delete budget refuses a request, the 429 has a `retry-after` header of `1`. Treat that as the shortest allowed wait, with no promise that the next attempt succeeds. If the 429 repeats, have the job back off exponentially.